**How to handle an invitation to a Claude artifact**

Email invitations to artifacts are in beta on Pro, Max, Ultra, Team, and Enterprise plans. An invitation arrives as an email from Claude that shows the inviter's address and the access you'll have.

**Decide whether to open it.** Open shared artifacts only from people you trust, and give someone else's artifact the caution you'd give a file from an unknown sender.

**To decline an unexpected invitation,** click "Report this invitation" in the email, or "Didn't expect this? Report this invitation" on the invitation page. Reporting declines it without notifying the sender, and that person can't invite you by email again.

**To accept:**

1. Click "View invitation" in the email.
2. Sign in to Claude in a web browser, using the address that received the invitation.
3. Click "Accept and open."

To come back later, bookmark the artifact or open the link in the invitation email again.

**Before you type anything into it,** find out whether the artifact uses shared storage, meaning saved information that everyone who opens the artifact can see. Items in a shared tracker are an example. Make that check before entering sensitive information.

**If the artifact is a doc made with Claude Docs,** Claude can work on it with you. Click "Start chat" at the top of the doc; after you've begun a chat, the button reads "Chat." Claude can do some of what your access level allows, and whatever it reads becomes part of a chat in your account.